**A coding assistant is promptable**

A coding assistant in which people ask for anything and get the code Claude writes is a promptable offering, since both instructions and output are open-ended. Offered with Enterprise Frontier Safeguards (EFS) on Claude Platform, it could serve only eligible end customers (your own customers who qualify for EFS). A fraud check, which is non-promptable because it limits instructions and output, could serve other customers as well.